"Claude Platform 101" is a Claude Academy course for developers that starts from a first API call, so that Claude can become part of a product. It has 13 lessons and 1 quiz and takes 1.5 hours. "Building with the Claude API" is much longer, at 67 lessons, 8 quizzes and 9 hours. It spans the full spectrum of working with Anthropic models through the Claude API: prompting, tool use, retrieval-augmented generation (RAG), agents, the Model Context Protocol (MCP) and production patterns.